The `bash` tool can change the local copy of a `read_only` memory store in a self-hosted Claude Managed Agents sandbox (beta). Custom tools and MCP servers served from the sandbox can do the same, because they run with the worker's permissions. To prevent local changes as well as uploads, disable `bash` for that agent and give it no custom tools or MCP servers that write to the sandbox's filesystem.